Three siblings run a small bicycle repair shop, and each has a different computer: one uses a Mac, one a Windows laptop, and one a Linux machine. They hold different individual Claude plans, and they want to know who among them can speak text into other programs.

The feature in question is quick write, which lets users dictate with Claude into other apps. It belongs to Claude Desktop for macOS, Windows, and Linux (X11), so the sibling on Linux should check that the machine uses X11. As of the December 17, 2026 Claude changelog entry, quick write was rolling out in beta on the Free, Pro, Max, and Ultra plans. A sibling on the Free plan is therefore on a listed plan, just as one on Pro, Max, or Ultra is.